`web_search` returns cited results in the same Claude Messages API response as the request, because it is a server tool and the search runs on Anthropic's infrastructure. A client tool, which runs in the developer's application, works differently. With `get_weather`, the first response holds a `tool_use` block, and Claude can reply with the answer only after a second request delivers the tool's output. A server tool's direct results are subject to one exception: a call made in the same group of parallel tool calls as a client tool.